**Disconnecting a customer from one app or from every app**

An organization with several Claude Platform OAuth (beta) apps may want to end a customer's Linked billing connection to a single app and keep the others. For that, open the app in the Claude Console, go to its **Overview** tab, find the customer under **Linked customers**, and choose **Unlink** from the row menu. To cut every connection that the customer's profile has, including connections to test apps, go to the User profiles page. There the **Unlink** control is in the row menu, and also at the top right of each profile's page.